**Seeing `model_binding_mismatch` after routing a Claude Opus 5.5 conversation to Claude Haiku 5.5, yet the status is 200. Bug?**

That's expected. The switch counts as a downgrade: Claude Haiku 5.5 can't read Claude Opus 5.5's thinking blocks, so the Claude API leaves them out of that call. With the beta header on, each drop is reported like this:

```
{"type": "thinking_dropped", "reason": "model_binding_mismatch", "path": ...}
```

You get the same result when moving onto Claude Haiku 5.5 from any Opus 5-series model, Claude Sonnet 5.5, or a Claude Fable or Claude Mythos model, and when moving from Claude Haiku 5.5 to a model that can't read its blocks. The request returns 200 whether `prefix_mismatch_behavior` is `"error"` or `"drop_block"`, because that setting governs history edits, not model switches.